**What goes in Claude Code's `model` setting on Bedrock, Foundry or Google Cloud?**

*We're moving off the Anthropic API. I assumed I could write the model name the same way everywhere. True?*

Not quite. The `model` setting in Claude Code takes one of two things: a model alias, such as `opus` or `sonnet`, or a model name. What counts as a model name depends on your provider:

- **Anthropic API:** the full model name, such as `claude-opus-5-5`
- **Amazon Bedrock:** an inference profile ID or an ARN
- **Microsoft Foundry:** a deployment name
- **Google Cloud's Agent Platform:** a version name

When you change providers, replace the value with the form that provider uses, or choose an alias, which selects a model without an exact version number.